**Is the duplicate tool definition in our params a mistake?**

*A former teammate passed a tool to the streaming runner and also listed the same tool in `params.Tools`, with `EagerInputStreaming` on it. It looks like leftover code. Can I delete the second copy? We use the Claude API Go SDK.*

Leave it if you want `EagerInputStreaming`. With the beta streaming tool runner (`client.Beta.Messages.NewToolRunnerStreaming`), that field is set by describing the tool a second time. The tool stays in the `[]anthropic.BetaTool` slice given to the runner, and a `BetaToolParam` is also placed in `params.Tools`, where `params` is the `BetaMessageNewParams` request. That entry carries `EagerInputStreaming` along with the values of the tool's `Name()`, `Description()` and `InputSchema()`.

While you're in that code, confirm that the tool's handler checks its input, because the runner doesn't validate it against the schema.